**Pendo's 90% success rate for its Claude agent came from a synthetic benchmark, I assume?**

It didn't. Pendo reported a 90%+ success rate for its Claude-powered agent on evaluation sets where actual product managers (PMs) went through the results line by line and said yes or no, rather than on synthetic benchmarks. Zain Lakhani, Pendo's Chief AI Officer, called that a much harder bar than a benchmark score, because these PMs are the same people who would reject the output in production. He said the results made the decision to use Claude Managed Agents for Novus clear, and that "even the naysayer PMs couldn't tell if it was a human that did it or the agent."